After a long debugging session, a spreadsheet-formula helper crashes with an index error while reading the first item of `content`. The call was an on-demand compaction request (Claude API beta `compact-2026-09-04`), and no HTTP error was raised.

When a summary cannot be written, the API still answers 200. The `content` is empty, there is no `compaction` block, and `stop_reason` is the one from the summarization call itself:

- `max_tokens`: the summary was cut off.
- `model_context_window_exceeded`: the summarization prompt had no room.
- `refusal`
- `tool_use`
- `end_turn`: no text came back.

Only `stop_reason: "compaction"` signals a usable block. The helper should test for that value before touching `content` or dropping any messages, and should record the other five values separately, since each describes a different way the summary failed.